# Forum answer: "How do I watch and trim context size on a threaded agent?"

> My agent loop uses the Messages API with `thread` (Message Threads, beta header `message-threads-2026-08-12`). I only send new messages now, so how do I know how big the stored conversation is, and which trimming features can I turn on?

Measuring comes first. Token counting doesn't support message threads, so you can't ask it about the stored thread. Take your own copy of the full conversation, add `system` and `tools`, and count that without `thread`. Message Batches don't work with threads either, in case you planned to queue these turns.

The trimming features are mostly closed to you on a thread:

- **Compaction** is unsupported. If a request has `thread` and sets the `compaction` parameter, it gets a 400. The same status comes back when it sends a `compaction` block with the `compact-2026-09-04` beta header.
- **Context editing** has one permitted configuration, `clear_thinking_20251015` with `keep: "all"`. Every other form is unsupported.

A thread is append-only, so earlier turns can't be swapped for a summary in place. When your count gets too high, produce the summary in your code and start over with it as an ordinary message. The relevant parts of that new create request look like this:

```json
{
  "system": "<your system prompt>",
  "tools": [],
  "messages": [
    {"role": "user", "content": "<summary written by your code, then the next task>"}
  ],
  "thread": {"type": "create"}
}
```

Put your real tool definitions in `tools`, and continue from the new response `id` afterwards.